Three Opus choices exist for a refactoring agent that runs on Microsoft Foundry (hosted on Azure) and uses task budgets, the Messages API beta for advisory token totals across an agentic loop. They are Claude Opus 4.8, Claude Opus 5 and Claude Opus 5.5. A higher-numbered Opus model requires another platform. Microsoft Foundry (hosted on Anthropic), Claude Platform on AWS, the Claude API and Claude Models on Google Cloud, whether Anthropic managed or Google managed, all list task budget support for Claude Opus 5.6.